A front-end freelancer is pitching a client on moving an AngularJS app to React and wants to cite a comparable result without overstating it.

The code-modernization plugin for Claude Code was tried on AngularJS RealWorld (AngularJS 1.5), moving to React and TypeScript. It found 79 rules, 5 of them critical, and rewrote the articles service with 166 tests. It ran 29 comparison cases against recorded responses of the real API: 23 were identical, 6 differences were approved as deliberate, and none was unexplained. In these trials the tester played the person who approves differences.

The caveat for the pitch is who did the checking. This result was checked by the build step itself, and there was no separate verification run of the kind `modernize-verify <name>` performs, which re-does the work independently and gives one verdict per module.